A garden-design assistant serves landscaping firms, and one firm asks the developer to tell it how much it paid Anthropic last month. The developer opens the firm's profile in the Claude Console and reaches for the **Your spend** column.

That column answers a different question. In Claude Platform OAuth linked billing (beta), **Your spend** on the User profiles page is the app owner's own cost for that profile's requests, measured before Anthropic applies any credits. When the linked customer pays for a request, the request counts toward **Requests** and **Tokens** but adds nothing to **Your spend**. The page displays neither what the customer paid nor the customer's rates. The developer can report the firm's request and token counts from this page, but the amount the firm paid doesn't appear there.